Only 13 solutions were "meaningfully correct" out of 63 that were "technically correct", in figures cited by verifier_patterns.md in the math-olympiad plugin (anthropics/claude-plugins-official). The file's explanation for the difference is that solutions addressed the easiest reading the grammar allowed and missed the intended problem. These numbers are its evidence for Pattern 60, which it names the "Easiest-interpretation trap".